`message` and `case_ids` supply the text and the scope of a Safety Notice, a communication from Anthropic in Enterprise Frontier Safeguards (beta). `message` contains the request, warning or question in up to 2,000 characters and never quotes a Transcript, the readable copy of a prompt and Claude's response. `case_ids` gives the `id` of every Safety Case the notice concerns:

```json
"case_ids": ["rvc_01Hq3Zt8KpWv5NcR2yLbXs7D"]
```

If the list is empty, the notice addresses your organization as a whole.